**`GOOGLE_CLOUD_PROJECT`: supplies a value, selects nothing**

`GOOGLE_CLOUD_PROJECT` has a narrow job on Claude Models on Google Cloud (Anthropic managed): it provides the project ID when `ANTHROPIC_GOOGLE_CLOUD_PROJECT`, which is read first, isn't set. With only this variable present, the `ant` CLI (1.43.0 or later) doesn't use the platform. `ant` picks Anthropic-managed Google Cloud once the project, workspace ID or location is given through the platform's own variables, such as `ANTHROPIC_GOOGLE_CLOUD_WORKSPACE_ID`, or its own flags, such as `--google-cloud-project`.